**`usage.iterations` plus `stop_reason`: the two-part check**

`usage.iterations` and `stop_reason` together show whether server-side fallback produced an answer. Server-side fallback is the beta Claude Messages API feature that reruns a refused request on a different model.

| Check | Meaning |
|---|---|
| `usage.iterations` has an entry of type `fallback_message` | A fallback model ran |
| `stop_reason` isn't `refusal` | That model answered |

The first check alone isn't enough, because a fallback model can run and then decline.